Employees at a tile distributor reach the consent screen for a quoting agent without problems, but authorization never completes. The company's authorization server filters callers by source IP, and the network team prefers to leave that list unchanged.

OAuth fails here because the allowlist blocks Anthropic's back end from `/token`, `/register` and the discovery endpoints. Allowlisting Anthropic's egress ranges is one remedy. The other uses the MCP tunnel, in research preview on Claude Platform, to split the traffic. Backend-to-backend calls to `/token`, `/register` and the discovery documents travel through the tunnel, while browsers keep requesting `/authorize` on the existing public hostname, which the allowlist already includes.

Setup has three parts: a proxy route for the authorization server, split-endpoint metadata at `/.well-known/oauth-authorization-server`, and an MCP server `/.well-known/oauth-protected-resource` response that names the tunnel hostname as its authorization server.